Lena coordinates volunteers' tools for a food bank. She has just created a Slack channel for a winter drive, and she also has a group direct message with three organizers. She wants Claude's repositories and Plugins available in both.

Both plans meet a limit of Attach Bundle in the beta Claude Tag API. A Bundle holds Plugins, repositories, credentials and domains for Claude, and this endpoint attaches it to a Slack channel or Slack workspace:

```
POST /v1/organizations/claude_tag/bundles/{bundle_id}/targets
```

The channel or workspace must be set up already, because attaching never sets a channel up. Lena has to get the winter drive channel set up first and attach the Bundle afterward. The group direct message cannot be handled this way at all: a group direct message takes no Bundle, and a request to attach one to it returns 400.